`draft-support-reply` is one of two skills in the Gleap plugin for Claude. It drafts a reply to a Gleap support ticket and grounds that draft in two things: the help center and the customer's history. The skill's description says to use it when asked to answer, reply to, or respond to a ticket, or to write a customer response. The plugin sends replies only after the user approves them.